A graduate student named Wen inherited a lab's large simulation codebase and wanted Claude's help understanding it. Her first instinct was to tick every folder at once.

Wen is using the GitHub integration in a Claude project, a workspace where a set of chats share the same background documents. The recommended habit there is to start small: add a small subset of the codebase first and see how Claude interprets the code.

In her project, which must be private (not shared with other people), she selects **+** in project knowledge, chooses **GitHub**, picks the repository, marks one module's folder in the file browser, and selects **Add files**. She asks Claude to explain that module and looks at how it read the code. To widen the selection later, she selects the repository in project knowledge, picks more files and folders, and selects **Update**.